**The `user` message that carries browser results**

A new message with `"role": "user"` is the container for results of the Claude API's browser use tool (`browser_toolset_20260801`). It holds one `tool_result` per call. Each copies the call's `id` into `tool_use_id` and repeats the call's `toolset_name`.

```json
{
  "role": "user",
  "content": [
    {
      "type": "tool_result",
      "tool_use_id": "toolu_01D7FLrfh4GYq7yT1ULFeyMV",
      "toolset_name": "browser",
      "content": [{ "type": "text", "text": "Clicked element ref_3." }]
    }
  ]
}
```